**I've read the main build-agent instructions. Am I right that there are supporting files with more detail, and what does each cover?**

Yes, there are three. The build-agent skill in Anthropic's Small Business plugin, which turns an owner's repeated task into a reusable skill, lists these reference files:

- `reference/capture.md` covers getting a complete picture of the task without an interrogation.
- `reference/skill_authoring.md` covers the structure, the frontmatter and where approval gates belong. Approval gates are the points where a skill waits for the owner's go-ahead.
- `reference/gotchas.md` covers the failure modes that produce a skill nobody uses.

For questions about where a checkpoint should go, `reference/skill_authoring.md` is the relevant file.